Suppose you enabled preserved-thinking enforcement on a Claude Messages API request under the `thinking-binding-controls-2026-08-01` beta, yet `input_transformations` contains `thinking_mismatch_allowed`, the entry for a block that failed the check but still reached the model. Enforced requests cannot produce that entry, so the setting was removed before the request arrived. `drop_block_probe.py`, a script that replays captured conversations, counts the turn as not evaluated and reports an inconclusive run. The setting that went missing is `thinking.block_binding.prefix_mismatch_behavior`.